If a collaborator reports that they can read the conversation you sent but that none of the figures, tables, or files will open, the cause may be who they are or which plan the share came from. Recipients beyond your organization get messages only, and so does everyone when the sender is on an individual plan. That is the expected behavior of chat sharing through **Share** in Claude Science.